Before approving this week's supplier payments, a restaurant owner wants a list showing which of his accounts the money leaves and which account each supplier is paid into. He expects the suppliers' details to be shortened but figures that his own account will be written out in full. Anthropic's small-business plugin treats both alike. Its shared personal-data file, small-business/shared/personal-data.md, says that full bank account and routing numbers are never reproduced in any output, "for the business or for anyone it pays." The limit is the last four digits or the bank name. On his list, then, the restaurant's own account and each supplier's account can be labeled by bank name or last four digits, and no full account or routing number appears.